**Upgrading from Claude Fable 5.1 to Fable 5.2 on Amazon Bedrock's Messages API. Does on-demand compaction come along?**

Claude Fable 5.2 isn't listed for it there. On-demand compaction (the `compaction` parameter, beta `compact-2026-09-04`) is offered on Amazon Bedrock's Messages API for Claude Fable 5.1 and 5, Claude Mythos 5.1 and 5, Claude Opus 5.5, 5, 4.8 and 4.7, Claude Sonnet 5.5 and 5, and Claude Haiku 5.5.

Missing from that list are Claude Fable 5.2, Mythos 5.2, Opus 5.6, Opus 4.6, Sonnet 5.6 and Sonnet 4.6. All six do appear for Amazon Bedrock (bedrock-runtime), where the feature is available in beta through the InvokeModel API with the beta sent in the request body.